The Operations plugin for Claude Cowork is built to optimize business operations and keep an organization running efficiently. It covers five areas: vendor management, process documentation, change management, capacity planning, and compliance tracking. Among the skills it ships with are `/vendor-review`, for evaluating a vendor, and `/risk-assessment`, for operational risks. Where an admin manages plugins, it may not be available to a user yet.